**Seeing invisible characters in Claude Code output**

*Q: Two strings in my terminal look identical but won't compare equal. I suspect a hidden character. Can Claude Code reveal those?*

A: Yes, on Claude Code v2.1.326 or later. Set `CLAUDE_CODE_SHOW_HIDDEN_CHARACTERS` to `1` before launching:

```bash
export CLAUDE_CODE_SHOW_HIDDEN_CHARACTERS=1
claude
```

Invisible characters are then displayed as codes such as `<U+200B>`. This covers both Claude's replies and command output, so a hidden character shows up whether it's in something Claude wrote or in what a command printed. Setting the variable to `0` leaves such characters invisible. If nothing changes after you set it, check that your Claude Code version meets the v2.1.326 minimum.